**Leaving deleted users out of a usage or cost report**

A report from the beta Usage and Cost Analytics API can omit rows that belong to users marked `deleted: true`. The removal is narrow: non-user identities keep their rows, and unattributed usage under `actor: null` is still returned. It works only on results grouped by requesting identity, so the request must include `group_by[]=actor` or it fails with status 400. The parameter that does this is `exclude_deleted_users`.